`fetch_device_logs` is the log tool behind an open question in the support-desk example plan of Anthropic's single-agent-loop-kit repository, dated 2026-10-08. The plan had given the `diagnostics` subagent the verdict `as-tool`, meaning that the main agent calls it as a tool. It then asked the owners whether `fetch_device_logs` could return only ERR/WARN lines, or search the log. If so, the plan said, diagnostics may be a `fold` into the main agent with a better tool instead.